**Start minimal and widen the key later?**

**Q:** I'm making a replacement Enterprise Admin API key in claude.ai. My plan is to tick one scope, test, then add the others. I'll copy the secret from the settings page when we deploy next week. Reasonable?

**A:** Both parts of that plan will fail. Scopes, the permissions that decide what an Enterprise Admin API key can reach, are fixed at creation: you can't add one to the key later. List every scope your program needs beforehand and select them all when you create the key.

The full secret is also shown only once. Copy it as soon as it appears and put it in your secrets manager. It starts with `sk-ant-api01-`.